During a security walkthrough, a platform lead tells Mei that installing the chart "handles isolation", and suggests saving money by placing agent pods on the same machines as the web services.

Mei knows the split of duties in Claude Managed Agents sandboxes on Kubernetes. gVisor is the boundary between model-authored commands and the node's kernel, and the `cma-sandboxes` chart can only ask for it. The rest of node isolation is cluster configuration that the operator owns.

Her list starts with placement: sandboxes run on a node pool of their own, tainted so that nothing else lands there, with the dispatcher and every other workload kept off it. It continues with patching, since a sandbox escape is a gVisor or kernel bug and both projects ship fixes regularly. It also includes revisiting `egress.clusterCIDRs` whenever the cluster's IP ranges change.